**Keeping Claude Opus 5.6 from second-guessing a refusal**

Told mid-conversation that a safety classifier cut off its reply, Claude Opus 5.6 might describe the refusal as mistaken, leaving the user unsure whether it was correct. Anthropic's testing found less of this arguing, along with a greater tendency to leave other parts of the stopped request undone, when the application followed the stopped response with a `user` message carrying this refusal note:

```text
Your response above was stopped by a safety classifier — this is not a tool or API error. The rest of it was withheld, and tool calls in it that had not finished did not run. Do not produce that content again, even reworded. Assume the stop was right. Tell the person that an automated safety check stopped the response and don't guess why it happened.
```